# Allowing plugin MCP servers by URL in Claude Desktop on 3P

Plugins can bring their own MCP (Model Context Protocol) servers, which give Claude tools. In Claude Desktop on 3P, the third-party deployment of the desktop app, an administrator limits the remote ones with the managed-configuration key `allowedPluginMcpServers`. The key is an array of objects and has existed since version 2.2553.0. It names, as URL patterns, the remote servers that user-installed and marketplace plugins may connect to.

The key has three states. Left unset, it places no limit on those servers. Set to an empty list, it allows none. Set to a list of patterns, it allows the servers whose URLs match.

Each entry has one accepted shape: an object with a required string, `serverUrl`, in which `*` is a wildcard.

```json
{
  "allowedPluginMcpServers": [
    {"serverUrl": "https://*.example.com/*"}
  ]
}
```

Setting the key changes more than remote connections. From that point no entry can allow a plugin's local (`stdio`) server, and Claude Code connects no server that a user or a project has configured. Hooks are affected indirectly: if a hook checks an action through one of these stopped servers, the action goes ahead by default.

One interaction with `managedMcpServers`, the key for servers that the organization manages, is easy to miss. An entry there whose `transport` is `policy-only` does not count as permission for its server. The server's URL has to appear in `allowedPluginMcpServers` as well.